**Decision guide: getting SSO for a Claude Console organization**

Single sign-on (SSO) settings for Claude and Claude Console live in a parent organization, an entity that linked organizations share. Enterprise plans get one automatically at setup, and Team plans get one at the first start of domain setup, whether or not SSO is ever enabled. Console organizations don't get one automatically, so the route depends on what else the company has.

**The company has a Team or Enterprise plan, and platform.claude.com/settings/identity opens.** Access to that page indicates that the Console organization is already linked to the plan's parent organization and that SSO is configured.

**The company has a Team or Enterprise plan, and the page is not accessible.** An Owner on the Team or Enterprise plan can initiate a merge, which links the Console organization to their parent and its existing SSO configuration. The request has to come from that side. Merge Organizations is offered only on Claude (claude.ai), so a Console organization can be invited but can't start a merge. After merging, it gains the Identity and access page in Organization settings, where SSO and provisioning are configured.

**The company has no Team or Enterprise plan.** Contact Anthropic's Sales team and request a parent organization for the Console account. When it has been created, the Identity settings page appears in Claude Console and SSO setup can go ahead.

The parent also affects provisioning, the way users are added to an organization once SSO is configured. Invite only and JIT work for Team, Enterprise and Console organizations. SCIM is limited to Enterprise organizations and eligible Console organizations, and a Console organization merged with a Team plan's parent won't have it.